Three deployments serve a satellite imagery company's Claude Enterprise MCP tunnel: a Helm release, a Docker Compose host, and an Argo CD application installed as `imagery-west`. While responding to a leaked token, the engineer isn't sure how the commands map onto each.

These defaults hold unless a step says otherwise:

- **Helm:** commands assume `values.yaml` and the name `mcp-tunnel`.
- **Docker Compose:** commands run inside that install's deployment directory.
- **Argo CD or `kubectl apply`, Kustomize included:** use the Helm instructions wherever the tool has none of its own.
- **Another install name:** put it in place of `mcp-tunnel` in each of that install's steps and commands, on linked pages too.

The Argo CD deployment falls under two rules. It follows the Helm path where no Argo CD instructions exist, and `imagery-west` replaces `mcp-tunnel` throughout its commands.